**I typed `/effort` in Claude Code with nothing after it and a slider came up. Is that supposed to happen, and how do I work it?**

Yes, that is intended. Claude Code 2.1.111 changed `/effort` so that calling it without arguments opens an interactive slider. Move between the effort levels with the arrow keys, then press Enter to confirm the one you want. The command exists to tune speed versus intelligence, and the same release gave it another level to offer: `xhigh` for Claude Opus 4.7, which sits between `high` and `max`.